A direct agreement between a platform and its customer is the basic condition for that customer's Enterprise Frontier Safeguards (EFS) eligibility. No one else can be eligible, and the platform treats every other customer as a customer without EFS. Some platforms also have their own criteria that Anthropic approved in writing. Where such criteria exist, the platform applies them first and turns to Anthropic's eligibility list afterward.